Only one field needs a value when a single Claude Desktop machine is connected to Claude for Government by hand, because the provider, credentials, and model list all arrive from Claude for Government once the user signs in. That value is the complete address `https://<claude-for-government-host>/gateway-api/user/bootstrap`, and the field is **Bootstrap config URL**. It lives under **Source**, a sidebar entry that looks dimmed at the bottom of the list on an unconfigured machine but can be clicked. With developer mode enabled, the window opens from **Developer** > **Configure Third-Party Inference**, the correct choice even though the label suggests otherwise.